The platform team at an insurance software firm runs its own gateway in front of Azure AI Foundry to track usage by department. Claude Code in the terminal already went through it, but Hiro, the team's engineer, noticed that the company's third-party (3P) deployment of Claude Desktop still called the Foundry resource directly.

The setting he needed arrived in Claude Desktop v2.110.0 (2026-09-15). For 3P deployments, that release added `inferenceFoundryBaseUrl`, which routes Azure AI Foundry requests from Chat, Cowork, and Code through a gateway or proxy you run instead of the resource's own endpoint. It takes the same value as Claude Code's `ANTHROPIC_FOUNDRY_BASE_URL`. Hiro can copy the value his team already uses for `ANTHROPIC_FOUNDRY_BASE_URL` into `inferenceFoundryBaseUrl` in the deployment's configuration, and Foundry requests from all three parts of the app then pass through the gateway.